Cmd+/ is the keyboard shortcut that shows all shortcuts available in the Code tab of the Claude Desktop app on macOS. The Code tab is where Claude Code runs inside Claude Desktop. Windows users get the same list by pressing Ctrl+/. Because it covers every shortcut the Code tab offers, this one key combination is enough to look up the others, such as those for starting a session or toggling the diff pane.